Enabling the Compliance API with AWS credentials takes a SigV4-signed curl request that supplies an access key ID and secret through `--user`, a session token header and a workspace ID header:

```bash
curl https://aws-external-anthropic.$AWS_REGION.api.aws/v1/organizations/compliance_settings \
    -H 'Content-Type: application/json' \
    -H 'anthropic-version: 2026-10-21' \
    --aws-sigv4 "aws:amz:$AWS_REGION:aws-external-anthropic" \
    --user "$AWS_ACCESS_KEY_ID:$AWS_SECRET_ACCESS_KEY" \
    -H "x-amz-security-token: $AWS_SESSION_TOKEN" \
    -H "anthropic-workspace-id: $ANTHROPIC_AWS_WORKSPACE_ID" \
    -d '{"state": {"type": "enabled"}}'
```

The region in `$AWS_REGION` appears in both the host name and the signing string. This is the Claude Platform on AWS form of the beta Update Compliance Settings call, `POST /v1/organizations/compliance_settings`.